**How many saved agents can one Managed Agents agent spawn as threads? Is there a cap?**

The list of them is capped at 20 entries. In the Claude Managed Agents subagents configuration, the optional `predefined_agents` array names the predefined agents, meaning saved agents, that the agent can spawn as session threads, and it accepts at most 20.

The field defaults to null, and null means the same thing as an empty list: no predefined agents. These two configurations both give the agent none:

```json
{"type": "enabled", "predefined_agents": null}
```

```json
{"type": "enabled", "predefined_agents": []}
```

Leaving the list empty is not allowed if `inline_agents` is disabled, since `predefined_agents` must then name at least one agent.